**Do we need to unmount memory stores because of the API restrictions?**

*I heard memory stores are restricted in limited sandboxes now, so I'm planning to remove them from our Managed Agents sessions. Right call?*

Leave them mounted. In Claude Managed Agents (beta, header `managed-agents-2026-04-01`), mounted memory stores keep working in cloud sandboxes with `limited` networking. The memory store restrictions apply only to Claude API calls made from the sandbox. What you heard concerns sandbox code that reaches `api.anthropic.com` and changes memory stores with API calls. Deleting a memory store that way, for example, fails with a key from any organization, including the one that runs the session. Review your sandbox code for such API calls and move the affected ones out of the sandbox.